**Troubleshooting: Claude API failures from the preserved-thinking check**

These entries apply to models with preserved thinking, such as Claude Mythos 5.1 or Sonnet 5.5 and later, where each `thinking` block's `signature` binds it to the conversation that produced it. A mismatch either drops the reasoning (`drop_block`) or fails the request (`error`).

**Blocks fail after the harness removed one from mid-conversation.** Only a contiguous window of the original thinking blocks passes. Dropping a run from the front, a run from the back, or both is accepted. A hole in the middle, or a changed order, fails the block following the gap and all later ones.

**A 400 rejects a block and the request must be retried.** Strip the rejected block and every thinking block after it, which leaves a valid window. If the history contains `role: "system"` messages, or two consecutive messages with the same role, strip all thinking blocks instead. Save a record of the strip.

**The retry succeeded, but the next request fails again.** The strip was probably not persisted, so the refused blocks were sent once more. Later requests must send the same stripped history. A removed block stays removed for good, because reinserting it invalidates whatever thinking the model produced while it was missing.

**The failure reads `kind=unrelated` / `pattern=foreign_prefix`.** A thinking block from a different conversation was replayed here. No prefix edit is involved, so searching for a rewritten system prompt or a trimmed message will not help. The bug is in how sessions are keyed, and correcting the key resolves it.